**Q: Do I have to set up a marketplace and install one of Anthropic's sample Claude Code mods just to see whether I like it?**

No. A mod, a plugin that changes how Claude Code looks and behaves, can be loaded for a single session. Clone the `anthropics/claude-code-playground` repository from GitHub, then load the mod's directory with `--plugin-dir`. The samples sit in `claude-code/mods`, so for `token-weather` the directory inside your clone is `claude-code/mods/token-weather`. To confirm it worked, check which mods the session loaded.

Even in a one-session trial, a sample mod runs with your permissions. List its hooks (its event handlers) and calls before loading it to see what it does.